A read-only token and no secrets: that is what GitHub provides to workflow runs that a maintainer has approved on a pull request from an outside contributor's fork, where the author does not have write access. Within those limits the tests, type check and format check are run. The file responsible for those three checks in Claude Code Action's repository, anthropics/claude-code-action, is `ci.yml`.